A logistics analyst, Dmitri, wants Claude to reach two systems. One is a popular commercial service, and the other is an inventory tool his company wrote in-house. He has been exporting spreadsheets from both and uploading them by hand.

Custom Connectors in Claude can cover both systems. A Custom Connector is the bridge between Claude and a remote MCP (Model Context Protocol) server, an internet-hosted server that exposes tools, prompts and resources. There are two routes. Where a third-party developer already provides a remote MCP server, Dmitri connects Claude to that existing server. For the in-house tool, his company can build its own remote MCP server, an approach that works for connecting any tool. Either way, he adds the server's URL through "Add custom connector" in Claude's Connectors settings.